When a dental clinic network retired its old scheduling vendor, the developer on call sent `DELETE /v1/organizations/claude_tag/bundles/{bundle_id}/credentials/{credential_id}` to remove the vendor's login from a Claude Tag Bundle. The answer was `400` with the error code `credential_read_only`, even though a `GET` on the same URL had returned the credential a minute earlier.

That pairing is expected in the Claude Tag API, which is in beta and available to Claude Enterprise organizations only. The returned credential had `read_only` set to `true`. The API can read such a credential, but it refuses both an update and a delete with `credential_read_only`. To remove the vendor's login, someone has to delete it in claude.ai, which is also where it would be edited. The developer can check `read_only` before sending either request and route those credentials to a person.